Claude Opus 4.7 and Claude Sonnet 5 are the earliest Opus and Sonnet models that work when an organization reaches Claude in Outlook through Amazon Bedrock, Vertex AI, Microsoft Foundry, or an LLM gateway. Those two and later versions are supported, and older generations are unavailable in Outlook on these third-party platforms. People who use a Claude account with a direct connection to Anthropic get their choices another way: their plan and their organization's settings determine which models appear in the model menu of Claude for Outlook.